One question at a time was fine for three demos, but an ML engineer facing 900 questions is sketching a job queue with a client per worker and custom backoff.

The Claude Cookbook's agentic search harness (Messages API, `claude-sonnet-5-5`) needs less. She wraps `sample()`, its per-question agent function, in a thread pool. The Anthropic Python client is thread-safe, and the SDK's built-in retry already covers 429 and 529 errors; the harness sets `max_retries=20` in place of the default 2.

```python
from concurrent.futures import ThreadPoolExecutor

with ThreadPoolExecutor(max_workers=50) as pool:
    futures = [pool.submit(sample, q["problem"]) for q in questions]
```

`questions` is the full dataset. At concurrency 50, DeepSearchQA-900 finishes in roughly 2 hours. Each question needs a try/except so that a refusal scores zero without aborting the run. Server-tool throttling returns HTTP 200 with `too_many_requests` in tool results, so retries won't help; she lowers concurrency or asks Anthropic support for higher tool rate limits.